The `<frontend_aesthetics>` prompt snippet steers Claude Opus 4.8 away from generic design. It works well alongside two techniques for variety: specifying a concrete design, and having the model propose options before building.

```text
<frontend_aesthetics>
NEVER use generic AI-generated aesthetics like overused font families (Inter, Roboto, Arial, system fonts), cliched color schemes (particularly purple gradients on white or dark backgrounds), predictable layouts and component patterns, and cookie-cutter design that lacks context-specific character. Use unique fonts, cohesive colors and themes, and animations for effects and micro-interactions.
</frontend_aesthetics>
```